**Getting just the letter for a multiple-choice question**

*How do I get Claude Opus 4.5 to return a single letter, with no explanation?*

Use a prefill, which is an `assistant` message placed last in `messages` that the model continues. End it just before the letter, and set `max_tokens` to `1`. With the Python SDK:

```python
import anthropic

message = anthropic.Anthropic().messages.create(
    model="claude-opus-4-5-20251101",
    max_tokens=1,
    messages=[
        {
            "role": "user",
            "content": "What is Latin for ant? (A) Apoidea, (B) Rhopalocera, (C) Formicidae",
        },
        {"role": "assistant", "content": "The answer is ("},
    ],
)
print(message)
```

The response's `text` is `C`, and `stop_reason` is `max_tokens` because the response ends after one token. Raise `max_tokens` for a longer answer.

Prefills work only on Claude 4.5 and earlier models that aren't retired on your platform. Claude Opus 4.5 is deprecated on Anthropic-operated platforms.